**Files that `cwc-fix` leaves unedited**

The `cwc-fix` command in Agent Battle, the Minecraft workshop in anthropics/cwc-workshops, tells Claude not to edit three directories and two scripts: `bot/`, `harness/`, `event/`, `setup.sh` and `host.sh`. It gives workshop rules as the reason. If Claude finds an actual bug in any of them, the instruction is to describe the bug, and the facilitator can fix it upstream.